Six teachers meet to redesign a school's science curriculum. Ideas come quickly, and the department head worries that nobody will have the energy afterward to turn the jumble into a readable account of what they concluded. Claude Whiteboards, one of the new artifact types Anthropic introduced for Claude, is built for this kind of session. It is a digital whiteboard that a team can use to lay out and organize ideas together in a meeting. Once the ideas are arranged, the team can ask Claude to summarize the findings. For the teachers, that means two steps: put the unit topics and suggestions on the board and group them while everyone is present, then request the summary from Claude.